A platform engineer at an e-learning company schedules a Friday upgrade of the link between claude.ai and a private course-catalog server. He skips the step about asking Anthropic, reasoning that the settings page for it is plainly there.

The link is an MCP tunnel, which lets Claude Enterprise members use a private Model Context Protocol (MCP) server as a custom connector. A visible **Tunnels** page in **Organization settings** doesn't prove access: organizations in the claude.ai research preview already have that page, and they still have to request access before they upgrade.

Opening the existing tunnel's page settles which kind it is. A research preview tunnel shows a **Beta** badge or **Beta token**, or has no **Connect tokens** section. If it matches, he asks the Anthropic account team for access, includes the organization ID, and reads the guidance on upgrading from research preview first.